An online furniture store tags incoming product listings with Claude, sending the same block of tagging rules on every call. The developer wants prompt caching to reuse that repeated prefix, but the rules are fairly short, about 1,300 tokens, and a prompt has to reach a minimum length before it can be cached.

That minimum depends on the model. On Claude Opus 4.8 (`claude-opus-4-8`), the minimum cacheable prompt length for prompt caching is 1,024 tokens, which is lower than the minimum on Claude Opus 4.7. The store's 1,300-token block is above 1,024, so it meets the length requirement on Claude Opus 4.8. A 600-token prompt would fall below the threshold.

A team that ruled out caching on Claude Opus 4.7 because its prompts were too short should measure them again against the 1,024-token figure when migrating to Claude Opus 4.8.